**Registering a Windows deployment for brokered sign-in**

Deploying Claude Desktop on 3P to Windows machines with brokered Microsoft Entra ID sign-in, where the operating system rather than a browser handles the login, calls for a redirect URI specific to the app registration. Copy the registration's Application (client) ID, then open **Authentication** and the **Mobile and desktop applications** platform. The entry to add carries the copied ID in place of the final segment of `ms-appx-web://Microsoft.AAD.BrokerPlugin/APPLICATION_CLIENT_ID`.